**One of the workers was still waiting for my tool result, and then it was archived mid-run. I thought threads lived until the run ended?**

The end of the run is the latest point for archiving, not the only one. In Claude Managed Agents (beta), the server can archive a workflow run's thread earlier in two cases: the thread has returned its result, or the run is finished with it. Waiting on your client doesn't protect a thread from this. When a thread is still running or still waiting on your client at the moment of archiving, the server stops it first and then archives it.

The thread stays in the thread list afterward with status `terminated`, while the run itself can continue.